**True or false: five claims about Claude Platform releases in August and September 2025**

**1. "The C# SDK came out before the PHP SDK."**
False. PHP was first: `anthropics/anthropic-sdk-php` launched on August 27, 2025, and `anthropics/anthropic-sdk-csharp` followed on September 8, 2025. Neither was a stable release at launch, since Anthropic introduced both in beta.

**2. "The web fetch tool returned only short snippets of HTML pages."**
False on both counts. At its beta launch on September 10, 2025, the tool allowed Claude to retrieve full content, and it covered PDF documents as well as specified webpages.

**3. "The Claude Code Analytics API reported daily aggregates."**
True. Launched on September 10, 2025, the same day as web fetch, it let organizations pull daily aggregated usage metrics for Claude Code from their own programs. Cost data, tool usage statistics, and productivity metrics were all included.

**4. "The Usage and Cost API and the Claude Code Analytics API were one release."**
False. The Usage and Cost API arrived earlier, on August 18, 2025, and was aimed at administrators who wanted programmatic monitoring of their organization's usage and cost data. The analytics API came about three weeks later and concerned Claude Code specifically. Cost data featured in both, which explains the mix-up.

**5. "The Admin API gained a way to retrieve organization information in August 2025."**
True. Anthropic added an endpoint for that purpose on August 18, 2025, announced together with the Usage and Cost API as a separate item.